# Decision guide: which key to use for List Connector RBAC Roles

The List Connector RBAC Roles endpoint belongs to the Claude Connectors API, which is in beta for Claude Enterprise organizations. It reports what each RBAC Role grants for a Connector, and it accepts three scopes across two kinds of key.

| Key | Scope | Condition |
|---|---|---|
| Admin API key | `read:connectors` | None stated beyond the scope |
| Admin API key | `read:org_audit` | None stated beyond the scope |
| Compliance Access Key | `read:compliance_org_data` | Accepted only while the Compliance API is enabled |

**Reading the key's own organization.** Any of the three works, and `organization_id` can be left out. A key with no organization of its own is the exception and must always send it.

**Reading a child organization.** Use a `read:org_audit` or `read:compliance_org_data` key that was created for all of the parent organization's linked organizations, and pass the child's UUID or `org_`-prefixed ID as `organization_id`. Any other key is confined to its own organization's ID and gets a 404 for a different one. A 404 also comes back for an organization that is not a child of the key's parent or where the Connectors API is unavailable, while a value in neither ID format gets a 400.

**Resolving `unknown` entries.** A `permission` of `unknown` means the role's access was not determined. The first remedy is rereading the page; if the value stays, the role's permissions have to be listed through the List RBAC Role Permissions endpoint. That endpoint requires one of its own scopes, and `read:org_audit` is one of them.

**Showing role names.** Entries carry `rbac_role_id` but no name. The `display_name` comes from the Get RBAC Role endpoint, whose scopes are separate and need to be checked for the chosen key.